The default workspace of your Claude Console organization is the only workspace from which a review request for sign-up from your connector (Signing in with Claude beta) works. Switch to it, open the OAuth app's **Settings** tab and click **Submit for review** under **Connectors**. A request covers up to 10 connectors whose servers use that app's client ID. The Console might also let you submit connectors with the app's own review. Some changes and data settings block or cancel a request.